A regional credit union has twelve branches, and each branch manager set up their own rules for what callers hear after hours and on public holidays. Some lines ring endlessly on Thanksgiving. Ruth, the IT administrator, wants every branch to behave the same way without clicking through each one by hand.

The Zoom Phone skill in the partner-built Zoom plugin for Claude includes a call handling admin automation scenario for this. It uses Zoom Phone's call handling APIs to standardize routing for three periods: business, closed, and holiday. The routing applies to users, auto receptionists, and call queues. Ruth could use the APIs to apply one consistent set of rules across individual staff lines, the automated greeters at each branch, and the shared queues. The plugin is in Anthropic's knowledge-work-plugins repository.